Did the warm-up call store anything? A `max_tokens: 0` pre-warm request to the Claude API returns no text, so the evidence is in the token counts. One example response, from a request whose breakpoint was the default `{"type": "ephemeral"}`, reports `input_tokens` 8 and `cache_read_input_tokens` 0. Its `cache_creation` object has `ephemeral_5m_input_tokens` 5120 and `ephemeral_1h_input_tokens` 0, meaning that the entry was written to the 5-minute prompt cache. The single number that confirms the write, also 5120 in that response, is `usage.cache_creation_input_tokens`.